Claude's connectors directory is where Claude lists Model Context Protocol (MCP) servers, MCP being the protocol for connecting AI agents to applications. As of July 28, 2026, Anthropic said the directory listed over 950 MCP servers. Anthropic also reported that they were used by millions of people every day. The figures appeared in Anthropic's announcement of the MCP 2026-07-28 spec release.